Chat logs from a hotel's front-desk widget are messy. Many open with the agent's greeting, guests often send two messages in a row, and plenty end with the guest's "thanks". An engineer wants to turn them into training examples for finetuning Claude on Amazon Bedrock.

The Claude Cookbook's August 2024 tutorial on finetuning Claude 3 Haiku gives four rules for the `messages` list in each line of the JSONL dataset:

- It holds at least two messages.
- The first message is from the "user".
- The last message is from the "assistant".
- User and assistant messages alternate.

The engineer can therefore drop the opening greeting, merge a guest's back-to-back messages into one, and trim the closing thanks. The shortest valid list is:

```json
[{"role": "user", "content": "When is checkout?"}, {"role": "assistant", "content": "Checkout is at 11."}]
```